Anthropic's financial services guide to building autonomous AI agents describes how it sees leading teams responding to the costs of manual operations. According to the guide, these teams are deploying AI agents that tackle interconnected challenges while working within existing constraints. The guide sets this approach against the alternative of patching each problem with a point solution, meaning a separate fix for each individual issue.